Two roommates are job hunting at the same time. One trains machine learning models and hopes to join a small company. The other works in security and would prefer a large employer. They wonder whether a single job source could serve both of them.

Dice, which has a listing in the Claude Marketplace for finding active tech jobs, addresses both cases in its description. According to that listing, Dice has "30+ years of tech-only specialization" and covers "every tech discipline from AI/ML to cybersecurity, across companies of all sizes." The two fields it names are the roommates' own, and the stated range of company sizes takes in both preferences. These are the listing's claims about Dice's breadth and depth.

Each roommate can search Dice's database conversationally within Claude, stating their own field and refining their criteria through chat.